Auto mode's built-in safety check in Claude Code is ending, and version 2.1.339 added two warnings about it. The first appears in sessions that connect to Anthropic directly or through a gateway and don't get the server-side check that replaces the built-in one. The second, for sessions that connect directly or through a gateway, describes what will change for hooks that edit tool input after the built-in check ends.